**Why can't my `read:plugins` key use `organization_id` for another organization?**

*I thought any admin key could switch organizations with that parameter when listing Plugin shares, but I get 404.*

Only some keys can. On List Plugin Shares (`GET /v1/organizations/plugins/{plugin_id}/shares`) in the Claude Plugins API for Claude Enterprise, reading a child organization requires a `read:org_audit` or `read:compliance_org_data` key created for all of a parent organization's linked organizations. Every other key, including yours, may pass only its own organization's ID as `organization_id`, and naming a different organization returns 404.

The parameter is otherwise optional, with one exception: a key that has no organization of its own must send `organization_id` on every request.